**The Claude Code self-hosted example test script dies instantly, before any session is created. Why?**

Look at its startup checks first. The script stops right away in three cases: `CLAUDE_TEST_ENVIRONMENT_ID` is unset (and the legacy `CLAUDE_TEST_POOL_ID` supplies no fallback), `E2E_REPLY_DIR` is unset, or the directory that `E2E_REPLY_DIR` names doesn't exist:

```bash
[ -d "$E2E_REPLY_DIR" ] || {
  echo "FAIL: E2E_REPLY_DIR ($E2E_REPLY_DIR) does not exist. The Stop hook on the runner needs it." >&2
  exit 1
}
```

The directory matters because the runner's Stop hook writes Claude's replies there and does nothing when it's missing. Create the directory, set both variables for the script, and export `E2E_REPLY_DIR` to the runner process too. Self-hosted environments are in public beta on Team and Enterprise plans.